Gareth, a lab manager, asked Claude for a color-coded Word document to guide his team's reading. What appeared in the chat looked plain, with headings and text but none of the colors or design he had requested, and he began typing a complaint asking Claude to redo it.

Before sending that, he should open the file. Claude's in-chat preview of a Word document shows only the basic structure. The full formatting, color-coding and design elements are in the actual document and don't appear in the preview. Gareth downloads the Word file and opens it to see its true form, and he makes his edits there too. Only the downloaded document tells him whether the color-coding by study type came out the way he asked.